An IT administrator, Leilani, is helping a colleague who relies on permission rules and wants to know whether an installed extension could approve the tool calls those rules would block.

Claude Code has a built-in guard that, when loaded, by default stops a user's mod (a plugin whose handlers run inside Claude Code) from making those approvals. On Claude Code v2.1.333 or later, Leilani checks for it like this:

1. Start a local terminal session.
2. Run `/plugin` and open the **Built-in** tab.
3. Search for the `cc-plugin-sec-default` mod.

A check mark on the **Security default** row tells her the guard is loaded in that session. If the row is absent, or if it reads `off by your organization`, the guard is not loaded there. The result describes the session in which she looked.